A logistics company forwards chat messages from outside couriers straight into its dispatch agent's session. The text arrives unlabeled, looking like something the company wrote.

In Claude Managed Agents (beta, header `managed-agents-2026-04-01`), including sessions with async tools where the agent calls tools from scripts, outside text can reach the agent in a `user.message` event. A message that an application relays is one such case. When the company's application relays a courier's words, it should say where they came from, for example by noting that the text was written by an outside courier.

Labeling lowers the risk but doesn't remove it. The `auto` permission policy can still treat the relayed text as the company's own instruction, so the developer should check what the application sends in messages and not regard the label as full protection.